Sofia manages two Google Cloud deployments of Claude Code's self-hosted Agent Proxy. In the first, she wants the proxy's identity to come from a file that she supplies. In the second, machines reach the metadata server at a nonstandard address.

For the first, `GOOGLE_APPLICATION_CREDENTIALS` (no default) gives the path of a credential file for the proxy's Google Cloud identity, in place of the metadata server:

```bash
export GOOGLE_APPLICATION_CREDENTIALS=/etc/agent-proxy/gcp-credentials.json
```

For the second, `GCE_METADATA_HOST` sets the metadata server's IP address, with an optional port. Its default is `169.254.169.254`.

```bash
export GCE_METADATA_HOST=10.0.0.9:8090
```

An IPv6 address goes in brackets, as in `[fd00::9]:8090`. Sofia can't enter her internal DNS name, because a host name is refused. The Agent Proxy also doesn't send session traffic to the address in `GCE_METADATA_HOST`.